The Copilot Money connector for Claude lists five tools that deal with spending categories in the Copilot Money personal finance app. Three of the names use the plural "categories" and two use the singular "category":

```
get-categories
get-categories-aggregated-key-metrics
get-categories-monthly-spent
get-category-key-metrics
get-category-monthly-spent
```

Because the connector is currently read-only, it can view categories but cannot change them.